Finding out what an organization that builds with the Claude API has used and spent means opening the Claude Console. A Claude Console organization's figures appear at platform.claude.com/spending/api-usage, the Usage page, and at platform.claude.com/spending/cost, the Cost page. A different question, how members of a Claude Enterprise organization use Claude, is answered in claude.ai by the Analytics dashboard, whose address is claude.ai/analytics.